Lena wants her nightly pipeline to log what happened whenever an operator stops a bulk classification job on Claude. She planned to record her own timestamp and throw the HTTP response away.

The response deserves keeping. The Claude API's Cancel a Message Batch endpoint, `POST /v1/messages/batches/{message_batch_id}/cancel`, returns a `MessageBatch` object. An example 200 response contains `id` (such as `msgbatch_013Zva2CMHLNnXjNJJKqJ2EF`), five timestamps named `archived_at`, `cancel_initiated_at`, `created_at`, `ended_at` and `expires_at`, then `processing_status`, `request_counts`, `results_url`, and `type` with the value `"message_batch"`.

Lena can log `id` alongside `cancel_initiated_at`, which in the example reads `"2024-08-20T18:37:24.100435Z"`. A successful response does not mean that all work has stopped, since in-progress, non-interruptible requests may still complete.